**An on-call engineer asks:** A pager alert woke me up with "This page of the session's transcript is too large to read, and retrying will not help." I didn't write this job. What produced it?

**Answer:** That text comes from the Claude Compliance API's local session messages endpoint, `GET /v1/compliance/apps/sessions/local/{session_id}/messages`. Local sessions are the ones that run on users' machines, and a very large one can trigger this on a page of its transcript. The response is a 400 with type `invalid_request_error`.

The rest of the message tells you what to try. If the job reads newest first (`order=desc`), read that session oldest first: omit both `order` and `page`, then follow `next_page` from each response. Resending the failed request won't help.